**Detecting an unloaded MCP server from a script**

A script that runs Claude Code with `--mcp-config` may need to know whether one of its Model Context Protocol (MCP) server entries was skipped. That information is available when the run uses `--output-format stream-json`. Look at the `system/init` event in the output: skipped entries are reported there, in the field named `mcp_server_errors`.